**Where to put a Claude Code hook configuration**

After choosing a hook, meaning a command that Claude Code runs automatically on an event, a user needs a place to configure it. That place is a file named `settings.json` inside the `.claude/` directory, giving the path `.claude/settings.json`. The directory may not exist yet, and in that case Claude should recommend creating `.claude/`. This guidance comes from the "Hook Placement" part of `hooks-patterns.md`, the hooks reference of the claude-automation-recommender skill in the claude-code-setup plugin.